**Q: My repo has some Kotlin scripts alongside the regular source. Am I right that the Kotlin LSP plugin for Claude Code handles both kinds of file?**

Yes, both are covered. The Kotlin LSP plugin for Claude Code works with Kotlin source files, which use the `.kt` extension, and with Kotlin script files, which use `.kts`. Its listing in the Claude plugin marketplace describes what it provides for these two file types as "IDE-quality code intelligence". That phrase is the listing's own characterization, and the listing connects it to technology from IntelliJ IDEA. Keep in mind that the plugin is optimized for JVM-only Kotlin Gradle projects, so that is the project setup it is tuned for.